**I've run helpdesks for years, and my impression is that Unthread pitches its Claude plugin as a way to keep track of how the helpdesk is performing from within an AI workflow. Have I understood the positioning correctly?**

That reading matches how Unthread is presented in the Claude marketplace. Its listing calls Unthread a "support intelligence layer" and says it "helps you stay on top of your helpdesk's performance." The listing also invites users to make Unthread "a native part of your AI workflow". Both phrases are the listing's own description of the product. The concrete activities it attaches to that description are searching conversations, monitoring SLAs (service-level agreements) and analyzing support metrics directly from Claude.